**Decision guide: does Passport & ID Photo fit the job?**

Passport & ID Photo is a Claude marketplace plugin that makes passport and ID photos. Four questions settle whether it suits a given need, and each answer follows what the plugin's listing describes.

**1. Where is the starting picture?** The plugin works from a photo in the user's MegaScenes library. A picture stored there is the input that the listing describes.

**2. Is the required format among those listed?** The plugin sizes photos to these formats:

- Australia
- Canada
- China
- EU/UK/Italy
- India
- Japan
- US

Someone who needs a UK or an Italian photo should look at the EU/UK/Italy entry, which groups those places under one format. A format for any other country is not named in the listing.

**3. Is retouching wanted?** Anyone hoping to have facial features touched up will not get that from this plugin, because Passport & ID Photo does not retouch the face.

**4. Is a print sheet needed?** Beyond the passport or ID photo itself, the plugin can produce a print sheet. This extra is optional, so it can be left out when the photo alone is enough. When a sheet is wanted, two sizes are on offer, 4x6 in and 10x15 cm.

As an illustration, a user with a MegaScenes portrait who needs an Australian-format photo and a 4x6 in sheet is covered on the input, the format and the sheet. A user who needs a format outside the seven above has no listed option.